**Why an Admin API key does not work for federation issuers**

A caller who tries to authenticate to `/v1/organizations/federation_issuers` with an Admin API key is using a credential that these endpoints do not accept. This holds for all five federation issuer operations in the Claude platform's beta organization API, whether the caller wants to create, list, get, update or archive an issuer. What each of them requires instead is an OAuth access token, and that token must have the `org:admin` scope.